Lucas, a solo game-tools developer, wants several narrow helpers on his project instead of one assistant doing everything. He also wants to be able to see which tools each helper may use, and he wonders where such definitions would end up.

In the Aqua plugin on the Claude marketplace, `aqua-agents` does this. It is stage 5 of AQUA (AI-powered Quality & Unified Application Engineering), and it creates the project's subagents. The stage designs a small team of agents, and each agent is given one job, the skills it uses and the tools it may touch. It then writes the agents to this location:

```
.claude/agents
```

Lucas can look in that folder after the stage runs to find the team designed for his project. Stage 6, `aqua-feature`, comes next in the numbering.